**Running only part of the analysis**

A user who cares about just one or two questions does not have to run everything, since one stage or two stages can be requested alone. A full run has three, beginning with default attack surface reduction, continuing with the early reachability audit, and ending with the configuration interaction audit. Together these stages form the attack surface analysis in the Claude Security plugin for Claude Code.